Less than two weeks was enough to pull over six miles of lead cable out of Lake Tahoe, closing what Anthropic calls a 70-year environmental issue in its case study of the Tahoe Lead Removal Project. The removal was completed in November 2024, two months after a September 2024 announcement that had followed the first regulatory authorization by only days. The company that made the announcement and carried out the removal was AT&T.